**Claude declined a request. Can my C# code find out why?**

Yes. In the Anthropic C# SDK, a declined request comes back with `StopReason` equal to `"refusal"`, and such a response includes `StopDetails`, a structured object holding a category and an explanation. Check the stop reason, then pattern-match the details:

```csharp
if (response.StopReason == "refusal" && response.StopDetails is { } details)
{
    Console.WriteLine($"Category: {details.Category?.Raw()}");
    Console.WriteLine($"Explanation: {details.Explanation}");
}
```

The `is { } details` pattern binds the object only when it is non-null. The category is read with `details.Category?.Raw()`, using the null-conditional operator, while `details.Explanation` is read directly. In this snippet, `response` is the message returned by your Messages API call.